**`offline_access` belongs in place before the first customer**

`offline_access` is the scope behind refresh tokens in Linked billing (Claude Platform, beta), and the **Offline access** setting is what lets an app ask for it. Enable that setting before any customer links. Enabling it afterward is possible, but each customer who is already linked then has to approve again before you hold a refresh token for them. Those customers stay linked while this happens; you don't unlink them first.